**Do I concatenate the text from before and after a resume?**

*After resuming a paused turn with Resumable Messages, do I stitch the old fragment to the new text? And how do I know it's done?*

No stitching of that block is needed. In Resumable Messages, the Claude API beta that continues a long turn through a resumption token, the interrupted block is delivered whole on resume. It holds the output produced before the pause plus the new output, so prepending your old fragment would duplicate text.

A `stop_reason` of `end_turn` signals that the turn is finished. For example, if response 1 completed a thinking block and paused inside a text block, the final assistant turn is the thinking block from response 1 and the full text block from response 2.